The moderator of a gaming community has a research bot working in a browser, but her members talk on Discord and will not open a separate page. If the bot is the Chat SDK × Claude Managed Agents quickstart (`managed-agents/chat-sdk` in the anthropics/claude-quickstarts repository), swapping a few lines in `src/bot.ts` moves the analyst to another surface. That file holds the Chat SDK instance, the web adapter and the message handler, and Vercel's Chat SDK has adapters for other platforms, Discord among them.

She first sets up the platform's app by following the adapter docs at chat-sdk.dev/adapters. Then she reads the porting notes, which are in the quickstart's `skill.md` under the heading "Two held streams, no webhooks". For the reasoning behind the app, the design notes live in `CLAUDE.md` and `skill.md`.